**Connecting Claude Desktop on 3P to Microsoft 365**

An organization that wants the Microsoft 365 connector bundled with Claude Desktop on 3P (third-party) gathers two values first: its Microsoft Entra directory (tenant) ID and an OAuth app client ID. They go in `tenantId` and `clientId`, both required. No transport is given. What the configuration window shows as Microsoft 365 is a `managedMcpServers` entry whose `server` value is `microsoft365`.

```json
{
  "managedMcpServers": [
    {
      "name": "microsoft",
      "server": "microsoft365",
      "tenantId": "<tenant-id>",
      "clientId": "<client-id>"
    }
  ]
}
```